**We've had Claude on Amazon Bedrock for a while, and a second team now wants Claude Platform on AWS. It's all Amazon, so our existing `anthropic[bedrock]` line covers them, I assume?**

That assumption doesn't hold. The Anthropic Python SDK treats Amazon Bedrock and Claude Platform on AWS as two separate integrations, and each one has an extra of its own:

```bash
# Amazon Bedrock
pip install "anthropic[bedrock]"

# Claude Platform on AWS
pip install "anthropic[aws]"
```

Your current service keeps `bedrock`. The second team installs `aws`, which is the extra for Claude Platform on AWS. Choose by the name of the product you are calling, since knowing that you run on AWS doesn't settle which extra applies.